**Where the hard part of tool use with Claude lies**

A developer who has finished a Python function like `get_current_datetime` still has work left to make it usable by Claude on Google Cloud's Vertex AI. Claude needs a description of the function, and it must then be wired into the application's chat system. That connection to Claude's tool-calling system is where the complexity is found, not in the simple Python code. The description takes the form of a JSON schema, written after the tool function and before the chat integration.